**Matching `id` to `tool_use_id` for server-side calls**

`server_tool_use` and `mcp_tool_use` blocks in a Claude Messages API response stand for server tool calls and MCP connector calls. One of them has no result yet when no later block in the same response carries its `id` as `tool_use_id`. An async tools loop needs this check to decide what to send next. In Python, with the response's blocks as dictionaries:

```python
def pending_calls(blocks):
    pending = []
    for i, block in enumerate(blocks):
        if block["type"] in ("server_tool_use", "mcp_tool_use"):
            if not any(b.get("tool_use_id") == block["id"] for b in blocks[i + 1:]):
                pending.append(block)
    return pending
```